**Q: Web tools are definitely on for our self-hosted Claude Managed Agents server, so why is my agent still rejected with a `400` that names a domain?**

Having web tools on is only part of the check. The server's `web_tools` settings also hold limits on what agents can read, and an agent has to stay inside them. When the end of the `400` message names a domain that isn't allowed, or a maximum content size, the agent goes beyond those limits.

Update the agent so that it fits: deal with the domain or the content size that the message names. Until the agent and the server's settings agree, you'll get the same `400` both when saving the agent and when starting a session with it.